**Workshop transcript: who does the base64 encoding in a Claude image request?**

**Instructor:** An image goes to the Claude Messages API as a block. The `user` message's `content` becomes an array, and in our Claude Opus 5.6 examples the `image` block is first, followed by `{"type": "text", "text": "What is in the above image?"}`.

**Attendee:** Do I always have to encode the picture?

**Instructor:** Only with a `base64` source. Compare the two shapes:

```python
{"type": "base64", "media_type": "image/jpeg", "data": image_data}
{"type": "url", "url": "https://platform.claude.com/docs/images/vision-example.jpg"}
```

The first one holds the encoded image. The second merely references it, and as written it has neither `media_type` nor `data`.

**Attendee:** Where does `image_data` come from in the Python SDK?

**Instructor:** Your own code builds it. Import `anthropic`, `base64`, and `httpx2`, then write:

```python
image_url = "https://platform.claude.com/docs/images/vision-example.jpg"
image_data = base64.standard_b64encode(httpx2.get(image_url).content).decode("utf-8")
```

That string becomes the source's `data` inside `anthropic.Anthropic().messages.create(model="claude-opus-5-6", max_tokens=1024, messages=[...])`.

**Attendee:** And from a terminal?

**Instructor:** The `ant` CLI encodes for you. An `@` before a path auto-encodes a binary file as base64:

```bash
ant messages create <<'YAML'
model: claude-opus-5-6
max_tokens: 1024
messages:
  - role: user
    content:
      - type: image
        source:
          type: base64
          media_type: image/jpeg
          data: "@./vision-example.jpg"
      - type: text
        text: What is in the above image?
YAML
```

**Attendee:** So there are three cases.

**Instructor:** Yes. A Python script encodes with the `base64` module, `ant` encodes on seeing `@`, and a `url` source, which the YAML writes as `type: url` plus a `url`, needs no encoding step from you.